**`gh auth login` and the GitHub connector**

`gh auth login` is the GitHub CLI command that people run first when the GitHub entry in `managedMcpServers` has no `clientId` in Claude Desktop on 3P (third-party). People on GitHub Enterprise Server add `--hostname` to the command. Older versions of the app drop a GitHub entry that lacks `clientId`, so administrators should update them before relying on such an entry.

```sh
gh auth login
```